Ben leads a platform team whose internal API has one permission for using the model and another for administration. He wants the token from Claude in PowerPoint to carry both, and he is tempted to add a permission from a second API as well.

The Claude Office add-in's `entra_scope` manifest key accepts a comma- or whitespace-separated list:

```
entra_scope=api://<guid>/use_llm,api://<guid>/admin
```

The Bearer token's `scp` claim then holds the space-joined list. All scopes must target the same resource, because one access token has one `aud` and MSAL cannot mint a token spanning two APIs. A value such as `api://torii/x,api://other/y` will fail or silently honor only one. Ben's two scopes share a resource, so they work, and he drops the second API. When every consented scope is needed, `/.default` is preferred over enumerating them.